Nadia runs IT for a logistics firm and has been asked to roll out an AI assistant inside the Microsoft Office apps her staff already use. Before she approves it, she wants to know how the data moves and whether activity and costs can show up in the tools her team already watches.

Claude for M365, which covers Claude for Excel, PowerPoint, Word, and Outlook, gives enterprise administrators both things. They can review the security architecture for the deployment mode they have chosen, and they can connect audit logs, usage analytics, and spend tracking to existing enterprise tooling. Audit data goes out through a custom OpenTelemetry collector endpoint. Claude's own usage analytics and spend tracking apply when users sign in directly with their Claude accounts. With a third-party platform such as Amazon Bedrock, Nadia would track usage and spend in her cloud provider's billing console and gateway logs.